**No cache hit on call one is expected**

After marking a long agreement in the system message for prompt caching, a developer may worry on seeing that nothing was read from the cache. On the opening Claude Messages API request this is normal, as the entry does not exist yet. That call writes the instructions and the document together, and only the user's question counts as plain input. In the response, `cache_read_input_tokens` is 0, `input_tokens` covers the user message, and the whole system message falls under `cache_creation_input_tokens`.